**Q: Why does everyone write `&amp;graph_client_id=` in the Claude for Outlook manifest? A normal query string uses a plain `&`, so I figured it was a copy-paste glitch.**

It's intentional. The Claude for Outlook manifest is an XML file, and XML cannot contain `&` by itself, so the separator has to be typed as `&amp;`, character for character.

A correctly edited line that points the add-in at your own Microsoft Entra application looks like this:

```xml
<bt:Url id="Taskpane.Url" DefaultValue="https://pivot.claude.ai/?m=outlook-1.0.0.5&amp;graph_client_id=YOUR_CLIENT_ID"/>
```

Replace `YOUR_CLIENT_ID` with your application's client ID. Don't worry if your file shows something other than `outlook-1.0.0.5`, because the version number can differ.